"All checks passed, so can I close the ticket?" asks an engineer at a pet food subscription company. He created an Amazon S3 bucket with his own scripts, retyping its policy and skipping the daily object reports for now.

Not yet. The bucket is for customer-owned storage in Enterprise Frontier Safeguards (EFS, in beta), which keeps a workspace's Sealed Safety Data in your own cloud account. **Test setup** in the Claude Console covers only part of a self-built setup. In the bucket policy, it checks just the two statements that refuse other setups' IAM roles. It doesn't look at the S3 Inventory configurations, which produce the daily reports, at all.

He should copy the bucket policy and the S3 Inventory configurations from the CloudFormation template, downloaded at the **Create in AWS** step of the **Connect storage** dialog, and compare his bucket with the template himself.